Anyone looking for notes from a past synchronous call on organizing Model Context Protocol (MCP) primitives, or wanting to start a longer conversation on the topic, should go to GitHub Discussions in the `modelcontextprotocol/progressive-disclosure-wg` repository. Call notes are placed there so they can be consulted later, and that venue is favored over drawn-out Discord threads by the MCP Progressive Disclosure Working Group.